**Reviewer says `"type": "adaptive"` is a behavior change. True?**

*Our Claude API requests to Claude Opus 5.6 have never included `thinking`. I added it only to get `"drop_block"`, and my reviewer worries I've turned on reasoning.*

```json
{
  "thinking": {
    "type": "adaptive",
    "block_binding": {
      "prefix_mismatch_behavior": "drop_block"
    }
  }
}
```

Your reviewer can relax on that point. Models with preserved thinking, Claude Opus 5.6 among them, think adaptively by default, so requests that omitted `thinking` were already in that mode. Spelling it out alters nothing else. The only new effect is `"drop_block"`: thinking blocks that fail the prefix check, because earlier content changed, get dropped where they'd have caused a 400. That needs the beta header `anthropic-beta: thinking-binding-controls-2026-08-01`, and dropping can cost more and affect output quality and latency.